Priya runs a four-lawyer employment firm. Her associates want an AI assistant to help with first drafts and contract review, but she has told them to wait because she worries that pasting client matters into a vendor's tool could expose confidences or undermine privilege.

Anthropic addresses this question directly for Claude. Its position is that lawyers and legal teams can use Claude for research, drafting, contract review, and litigation prep without putting privilege or client confidentiality at risk, provided they have the right configuration and the right practices. Priya should read that position for what it is: Anthropic's own perspective on its products and the public record as of June 2026, not legal advice. Anthropic says the right answer for a given practice depends on its jurisdiction, its clients, and its matters, so Priya still has to weigh those three things before she approves Claude for her firm.